`token-efficiency-audit` is one of the components of the Token Efficiency Audit plugin in the Claude marketplace. It runs a comprehensive token-efficiency audit on Claude usage patterns. According to the plugin's listing, the audit identifies input/output token waste, context-window inefficiency and low cache-hit rates, and it surfaces 11 standard optimization patterns.